**Does reminding Claude Sonnet 5.5 to report progress actually do anything, and under what setup?**

It does. At `high` effort, when Claude Sonnet 5.5 has a tool for messaging the user, a reminder from your harness (the code driving the tool loop) brings more frequent updates and shortens the longest silences. Task quality shows no measurable change.

The reminder in question is a one-turn note sent after several silent tool-calling steps, as a turn-scoped system message (in beta):

```text
The user hasn't heard from you in a while: say in a few words what you're doing, then continue.
```

That result is stated for `high` effort with a messaging tool available. Stop after two or three reminders if the turn stays quiet.